**Tokens in package-manager settings**

A release manager keeps the token for her team's private package feed in her npm settings file and asks whether an agent sandboxed on her Windows machine can see it.

With the profile read grant of the Anthropic Sandbox Runtime (Windows alpha) in place, it can. The grant deliberately leaves these configuration files readable so that a private feed's sign-in works inside the sandbox, and a sandboxed command can therefore read any token stored in them:

- npm: `%USERPROFILE%\.npmrc`
- pip: `%APPDATA%\pip\pip.ini`, `%USERPROFILE%\pip\pip.ini`, `%USERPROFILE%\.config\pip\pip.conf`
- NuGet: `%APPDATA%\NuGet\NuGet.Config`
- Maven: `%USERPROFILE%\.m2\settings.xml`
- Gradle: `%USERPROFILE%\.gradle\gradle.properties`
- git: `%USERPROFILE%\.gitconfig`, `%USERPROFILE%\.config\git\config`

To keep `.npmrc` unreadable in her own sessions, she lists it in `credentials.files` or `filesystem.denyRead`. To keep it unreadable in every session, she excludes it from the grant.